A temporary loss of read access, not a loss of data, is the outcome for two categories while Anthropic's Compliance API is off. Both can be read again as soon as the API is back on. The first category exists only in enrolled organizations: Access Transparency events, which come back through the Activity Feed. The second covers what keys read through the Admin API using the `read:compliance_org_data` scope, namely plugins, connectors, and connector requests.